`next_page` is the pagination field in list responses of Anthropic's Safety Cases API, a beta part of the Compliance API. Lists of Safety Cases and lists of Safety Notices (messages from Anthropic) both return it next to `data`, which holds the results. Send its value as `page` to get the following page, and repeat until it comes back `null`. A short page, or even an empty one, can arrive while `next_page` is still set, so the size of `data` doesn't signal the end. This is a final page:

```json
{ "data": [], "next_page": null }
```